A freelance developer has uploaded a client's analysis method to the Claude API and holds its ID. Her existing code sends ordinary messages with only a model and a prompt, and she is unsure what to add so that a request draws on the uploaded method.

What she uploaded is a custom skill, a package that teaches Claude a specific workflow. The Claude Cookbook custom skills tutorial (October 15, 2025) uses skills through `client.beta.messages.create` in the Python SDK. Besides `model`, `max_tokens=4096` and `messages`, the request carries a `container` that lists the skills, the code execution tool, and three beta flags:

```python
response = client.beta.messages.create(
    model="claude-sonnet-5-5",
    max_tokens=4096,
    container={"skills": [{"type": "custom", "skill_id": skill_id, "version": "latest"}]},
    tools=[{"type": "code_execution_20250825", "name": "code_execution"}],
    messages=[{"role": "user", "content": "Calculate key ratios: Net Income $120M, Shareholders Equity $1,200M."}],
    betas=[
        "code-execution-2025-08-25",
        "files-api-2025-04-14",
        "skills-2025-10-02",
    ],
)
```

`client` is an `Anthropic` client, and `skill_id` holds the ID from the upload. Managing skills through `client.skills` differs: it is generally available in SDK 2.x and needs no beta header.